**Two kinds of bad tool JSON, and why they get different remedies**

Eager input streaming on the Claude API (`"eager_input_streaming": True` on a user-defined tool) sends tool inputs without server-side validation. In a hand-written loop over `client.messages.stream(...)` in the Anthropic Python SDK, malformed input shows up in one of two ways, and the remedy depends on whether a `tool_use_id` exists.

*Input that parses but is wrong.* The SDK's parser tolerates damage. An unescaped quote inside a string, for example, can leave an object that is cut short or mistyped with no exception raised. The `tool_use` block is complete here and has an `id`, so the application can reply to it. It skips the tool and returns an error result:

```python
args = block.input
if not (isinstance(args, dict) and isinstance(args.get("path"), str)
        and isinstance(args.get("contents"), str)):
    tool_results.append({"type": "tool_result", "tool_use_id": block.id, "is_error": True,
                         "content": json.dumps({"INVALID_JSON": json.dumps(args)})})
    continue
```

*Input that does not parse at all.* The stream iterator raises `ValueError`. That happens before the `tool_use` block finishes, which leaves no identifier for a `tool_result` to point at. The remedy is to send the same turn again, and the `try` has to enclose the stream rather than just the final-message read.

```python
except ValueError:
    json_retries += 1
    if json_retries > 2:
        raise
    continue
```

Re-sending needs a ceiling, which is the purpose of `json_retries`. The counter returns to 0 whenever a turn streams successfully, because the limit applies to consecutive failures of a single turn and not to the whole conversation. API errors are a different exception type from `ValueError`, so this handler never catches them and they propagate to the caller.